**One of our end customers asked us to erase their data, but they want to keep using our product, which runs on the Claude API. If I delete their user profile, what do I put on their requests?**

You give them a replacement. On Claude Platform, the sequence for an end customer who stays after an erasure request is to create a new user profile, switch their requests to the new profile's ID, and only then delete the old profile with `DELETE /v1/user_profiles/{id}`.

Check two things before you begin. If you offer that customer zero data retention (ZDR), Anthropic has separate rules for replacing a user profile, and you should read those first. If the old profile is attached to a workspace, review the workspace steps before switching IDs, since the delete is refused until that workspace is archived.